Priya, an identity administrator at a publishing house, has been asked to approve Anthropic's app so editors can use their mail and files with Claude. She opens her password vault expecting to store a shared secret.

None is needed. For the remote Microsoft 365 connector in Claude Desktop on 3P, a tenant administrator (Global Administrator or Cloud Application Administrator) consents once, for the whole organization, to Anthropic's multi-tenant connector app. Consent creates a service principal in the tenant, and no secret is exchanged.

Priya copies the Directory (tenant) ID from **Entra admin center → Overview**, substitutes it for `YOUR_TENANT_ID`, and opens this URL:

```text
https://login.microsoftonline.com/YOUR_TENANT_ID/adminconsent?client_id=07c030f6-5743-41b7-ba00-0a6e85f37c17
```

She reviews the permissions and selects **Accept**, knowing that the list includes write scopes approved for every user. FedRAMP and GovCloud deployments use a different connector app ID in this URL, supplied by the Anthropic representative.